Claude via AWS AI Factories, which runs Claude in a customer's own data center on a deployment that AWS operates, is built for regulated and sovereign workloads. Anthropic describes the intended customers as those who need dedicated compute, those working in a highly regulated industry, and those under strict data sovereignty laws that require keeping data on premises.